**Q: Before I write any code, what are the steps of a bare-bones Zoom Scribe transcription pipeline, start to finish?**

The partner-built Zoom plugin for Claude (anthropics/knowledge-work-plugins) gives this minimal flow for Zoom AI Services Scribe in its Scribe Transcription Pipeline use case:

```text
input file or storage prefix
  -> generate Build JWT
  -> choose fast mode or batch mode
  -> submit Scribe request
  -> receive transcript JSON or batch job state
  -> persist transcript output
```

You begin with a file or a storage prefix and generate a Build JWT, the credential this flow uses. Next you pick fast mode (one short file, immediate response) or batch mode (long recordings or many files) and submit the request. Transcript JSON or batch job state comes back, and the last step is persisting the transcript output.